**`HEAD`, `objects`, and `refs` entries under Claude Code Bash sandboxing**

`HEAD`, `objects`, and `refs` are names that can make a folder look like a bare git repository. With Bash sandboxing on, Claude Code runs Claude's shell commands in a sandbox that limits writes and reachable hosts. Once a sandboxed command finishes, Claude Code can rename or delete a new entry with one of those three names, and that includes an entry you created yourself. A new `.git` file or an empty `.git` folder can be deleted as well.